`power-bi-dax-measures` is one of the skills included in Power BI Skills - Automations.app, a plugin in the Claude marketplace. According to the plugin's listing, the skill is for drafting and debugging DAX measures in Power BI. The description also names three related subjects within its scope: filter context, ratios, and subtotal behavior. It therefore applies both to writing a new measure and to fixing an existing one.